`medium` and `high` are the default effort levels of two consecutive Sonnet models in the Claude API. `high` is the default on Claude Sonnet 5.5, while `medium` is the default on Claude Sonnet 5.6. Since a given level doesn't mean the same amount of thinking on both models, testing several levels on real tasks is advised. The model with the `medium` default is the one positioned as the best mix of intelligence and speed for coding, agent, and enterprise work that is well scoped, and it goes by `claude-sonnet-5-6`.